`https://auth.claude.com/v1/oauth/par` is the pushed authorization request (PAR) endpoint for signing in with Claude (beta). Using it takes two steps:

1. Send the authorization parameters in the body of a request to this endpoint, which returns a `request_uri`.
2. Put that `request_uri` in the authorization URL, `https://auth.claude.com/oauth/authorize`.

The discovery document sets `request_uri_parameter_supported` to `false`, and PAR works regardless. That `false` says only that `auth.claude.com` doesn't fetch an authorization request from a URL that you host.